Writing her own thin HTTP client for a birdwatching log that summarizes sightings, a developer has Messages-style request bodies ready and needs to know which Amazon Bedrock endpoint should receive them. Her search results keep mentioning `InvokeModel` and `Converse`.

Those two APIs belong to a separate endpoint, `bedrock-runtime`. Claude in Amazon Bedrock serves the Messages API, the same request shape used with the Claude API, on the `bedrock-mantle` endpoint at this path:

```
/anthropic/v1/messages
```

Her client targets `bedrock-mantle` with that path. The endpoint runs on AWS-managed infrastructure, and both authentication and billing are AWS-native. She authenticates with a Bedrock service role (recommended), an IAM assumed role, or, if her client can't sign requests, a bearer token.